The Anthropic Python SDK and TypeScript SDK each offer multiple ways of streaming Messages from the Claude Messages API, where streaming means receiving the response incrementally. In Python, both sync and async streams are allowed. The Anthropic PHP SDK provides its streaming through the `createStream()` method. Each SDK's own documentation covers the details of its streaming options.